**How `allowed_hosts` entries match**

`allowed_hosts` lists the destination hosts of the outbound requests into which a vault credential's secret is substituted. It belongs to `networking` with `type: "limited"` on an `environment_variable` credential in Managed Agents (Claude API, beta). A plain entry matches the request host exactly. A wildcard entry such as `*.example.com` matches any subdomain of `example.com`, but it does not match `example.com` itself. Entries are bare hostnames, IPv4 addresses or `*.` wildcards, up to 16 in the list, and URLs, ports, paths and IPv6 addresses aren't accepted.